A newer model can cut the bill and still lose quality on a given workload. Anthropic saw this on 44 fully graded DeepResearch Bench II research tasks: cost per task dropped 61% at `low` effort, 54% at `medium` and 20% at `high`, while scores fell 5.8, 7.0 and 4.7 points at those same levels. None of the three 95% intervals included zero. The older, higher-scoring model was Claude Fable 5.1, and the cheaper one was Claude Fable 5.2, run ahead of its release.